For a ski-trip app, a nightly script scrapes resort pages and pastes the text into the agent's prompt so that it can report lift openings and ticket deals. The developer would prefer an agent that searches and reads those pages on its own.

A research agent on Claude Managed Agents (beta) gets web access through the agent toolset, `agent_toolset_20260401`, by switching on `web_fetch` and `web_search` by name. With the Python SDK, the `tools` argument of `client.beta.agents.create` looks like this:

```python
tools=[{"type": "agent_toolset_20260401",
        "default_config": {"permission_policy": {"type": "auto"}},
        "configs": [{"name": n, "enabled": True} for n in ("web_fetch", "web_search")]}],
```

Each item in `configs` names one tool and marks it `"enabled": True`, while `default_config` sets the permission policy to `auto`. If the agent also lists `{"type": "self"}` in a multiagent roster, the copies it delegates to have these same tools, so each one can research a resort online.